Contract redlining is one of four Claude-powered workflows used by Anthropic's legal team. In it, Claude compares document versions in Google Docs and Microsoft 365, highlights the changes, and recommends language from the company's commercial playbook. Anthropic describes the underlying work, comparing contract versions and recommending fallback language, as time-consuming, and Claude now carries out those steps.